A developmental biologist has listed and scored everything his project depends on. One assumption worries him: it got the highest risk score, and he couldn't test it until the third year, after building a new animal line. Should he press on?

The complete workflow of the scientific-problem-selection skill in Anthropic's Bio-Research plugin has a rule for this. In Phase 3 (Risk Analysis, Skill 2), each assumption is scored for risk on a 1-5 scale and for time to test. The phase's checkpoint asks, "Is your risk profile acceptable?" If assumptions scored risk 5 are more than 2 years out, the user returns to Skill 1, the ideation skill, to reframe the project.

His assumption is scored 5 and lies beyond 2 years, so he goes back to reframing before moving on to Phase 4, the impact assessment.